A Claude Enterprise organization with more than 20 plugin marketplaces won't see them all in one default response, because a page holds 20 items unless told otherwise. The page size can be set anywhere from 1 to 1000 with the `limit` query parameter. To continue past a page, take the response's `next_page` token (a string, or null) and supply it as `page`, which allows up to 2048 in length. Each page's `plugin_marketplace` objects sit in the `data` array. This is how pagination works on the Plugins API endpoint `GET /v1/organizations/plugin_marketplaces`.